**Continuing a paused response with a pending server tool**

To let a server tool run after a Claude API response pauses with that tool's call still lacking a result block, make the paused response the final message of the next request, in the `assistant` role. Appending a user message after it triggers `was found without a corresponding ... block`, and deleting that message is the fix. Provided the error text does not say the tool is undefined, this diagnosis applies when the earlier `stop_reason` was `pause_turn`.